A Claude Enterprise IP allowlist (beta) restricts entry to the organization that set it, and to no other. Blocked users remain able to sign in and work in a personal account or in different organizations. Access to the restricted organization returns once they connect through a listed network, which is what remote users need to do when they're on mobile data, on home Wi-Fi, or on a laptop that's off the VPN.